**Q: `max_tokens` or a task budget: which one do I pick to keep a Claude agent's output under control?**

It depends on the scope you care about. `max_tokens` is the hard limit on output. Thinking and text share it, and Claude doesn't write past it. Its reach is a single request, though: in a tool loop, every request has its own limit, so a long loop can produce many times that number in total.

A task budget is the Claude API setting for a target across a whole agent loop. Use `max_tokens` when one response must not run long, and set a task budget when you're aiming at a figure for the entire job. One exception to remember: a request with server tools can call the model more than once, so its `usage.output_tokens` can exceed `max_tokens`.